**Q: I wrote instructions inside one of my Claude projects, then started a chat outside that project, and Claude didn't seem to know any of it. Is something broken?**

Nothing is broken. Project instructions apply only to chats within the project they belong to, so a conversation outside that project isn't covered by them. Their purpose is to help Claude understand the specific context and requirements of that particular project. To have the instructions apply, hold the conversation inside the project. If some of what you wrote should apply everywhere, put it in Instructions for Claude, the account-wide setting that covers all of your conversations.